**Q: A colleague told me MakeBox for GoHighLevel only covers contacts, messaging and scheduling, with nothing on invoices or payments. True?**

That's mistaken. The MakeBox for GoHighLevel plugin in the Claude marketplace includes a skill named `makebox-ghl-commerce-finance`, which reviews GoHighLevel products, invoices, payments and commerce information. It does this in an authorized workspace. The confusion is understandable, because the plugin's short summary mentions contacts, conversations, SMS, appointments, pipelines and supported workflows and does not name invoices or payments. The commerce coverage appears in the list of what the plugin includes. The listing's word for what this skill does is "Review", so it is described as a way to look over product, invoice, payment and commerce information.